Upgrade day for a pet-grooming appointment bot meant editing one line: Claude Sonnet 5.5 became Claude Sonnet 5.6. The setting that kept reasoning off came along unchanged, and each request now returns 400 `"thinking.type.between_tools" is not supported for this model.`

That setting, `thinking: {type: "between_tools"}`, belongs to Claude Sonnet 5.5 alone, where it is the way to turn thinking off. Every other model rejects it, including Claude Opus 5.6 and Claude Sonnet 5.6, so being in the same family does not carry it over.

Substituting `{type: "disabled"}` is no fix on Claude Sonnet 5.6 or Claude Opus 5.6, since both return a 400 for that value too. On these two models the developer removes `thinking` and lowers effort:

```json
{"output_config": {"effort": "low"}}
```

Any code that still sends `between_tools` should do so only when the model is Claude Sonnet 5.5.